Annika writes trivia nights for pubs and has sent a co-host a Claude conversation containing next month's questions. She wonders whether a contestant typing a phrase into Google could land on the page.

She shared it with a public link, the snapshot feature on Free, Pro, Max, and Ultra plans. Every shared Claude chat page carries a "noindex" instruction, which is the standard way of telling Google and other search engines not to show a page in their results. The instruction is on her page as it is on all the others.

It is a request, though. Major search engines honor noindex, but Anthropic can't guarantee that every crawler on the internet does. Annika should count it as something the large engines respect, and not as a promise covering all crawlers.